**Q: I'm writing the README for an agent I built in the agent-sdk-workshop repo, using the template in `extend/_template`. For the run instructions I was going to tell people to execute my agent's script directly. Is that the convention?**

No, the template in anthropics/agent-sdk-workshop points readers to the `./workshop` command instead. An agent documented with the `extend/_template` README is run like this:

```bash
./workshop breakout <name>
```

Here `breakout` is the subcommand, and `<name>` is a placeholder that you replace with the name of the agent to run. In the template this command is the entire content of the "How to run" section, shown in a bash code block, so your README's run instructions can be that one line with the name filled in.